**Can I stop Claude Code from updating to an older build than the one my team tested?**

Yes, set `minimumVersion` in a Claude Code settings file. Once it holds a version number, neither background auto-updates nor the `claude update` command will install a release below that number.

Be aware of its limit: the key governs updates and nothing else. A machine that already has an older Claude Code build will still launch it. If you want Claude Code to refuse to start on anything below a given version, add `requiredMinimumVersion` as well, which is a separate key that works only in the managed settings your organization deploys.